A teammate's handoff note says "remember the Bundles" for our Claude-in-Slack rollout. I guessed that meant some package of channel settings like instructions and model. Right?

Not quite. In Claude Tag, a Bundle is a named set of access, and you attach it to a Slack channel. Instructions and model are settings, which you change separately through the Claude Tag API (in beta, and limited to Claude Enterprise organizations).

Your teammate's reminder is about timing. When you approve a channel, you set it up with `enabled` set to `true` (`Enabled` in C# and Go). Attach each Bundle that the channel needs right after that call, so the first session Claude runs there has its tools.